**Which URL and method remove a pending invite**

Suppose an organization has an invite that is pending and should no longer exist. To remove it with the Claude API, send a request to `https://api.anthropic.com/v1/organizations/invites/{invite_id}` with the invite's ID filled in, and use DELETE as the HTTP method. That pairing of method and URL is the Delete Invite endpoint, which sits in the beta organization part of the API.